An engineer at a freight brokerage maintains an inventory of dispatch channels and wants to know which Claude Tag identifiers could be swapped out when a colleague repeats setup in claude.ai.

In the Claude Tag API (beta, Claude Enterprise organizations only), replacement means that a repeat setup in claude.ai, with read-only mode off, replaces a channel's record, so the old `slch_` ID returns `404`. A channel is replaceable only if both conditions hold:

* It was set up with no settings, for example by Claude's first use, by adding Claude in Slack, or by a request with no settings.
* Nobody has since stored a setting on it or attached a Claude Tag Bundle to it.

Two values don't count as stored: the model that a code channel starts with, and a reply mode that a person chose in Slack. A dispatch channel whose read returns such a reply mode can still be replaced.